Two users of a Claude browser agent should each have their own toolset, and each toolset should begin with no approvals on record. In the beta browser toolset of Anthropic's Python and TypeScript SDKs, you get that fresh start from a factory function of your own that creates the approval set anew and returns a `confirm` callable around it. Run the factory one time for each toolset. Below, `decide()` is your approval logic, and the factory is `make_confirm()` (`makeConfirm()` in TypeScript).

```python
from anthropic.tools.browser import BetaConfirmContext

def make_confirm():
    granted: set[tuple[str, str, str]] = set()

    def confirm(context: BetaConfirmContext) -> bool:
        return decide(context, granted)

    return confirm
```